AUTONOMAD offers group trips, in which everyone votes and each person pays only their own share. The feature is not available through Claude, even though AUTONOMAD is listed as a travel plugin in the Claude marketplace. Its listing states that group trips are only on the AUTONOMAD website and its iOS and Android apps.